Searching the Claude API for a parameter that turns on remaining-token updates will find nothing, because the updates are automatic. After each tool call, the API gives Claude Haiku 4.5 and Claude Sonnet 4.5 a tag such as this:

```xml
<system_warning>Token usage: 35000/200000; 165000 remaining</system_warning>
```

Application code never sends it, and other models are not given it. The tag is part of context awareness, by which these two models track their remaining context window.